Nobody at the elevator service company can say for certain whether setup worked. Its technicians' fault-code helper lives in a workspace with Legacy zero data retention (Legacy ZDR), and the developer has been rereading emails from Anthropic for proof that a model requiring retention is now allowed there.

One request answers the question. The data retention exemption, obtained through the Enterprise Frontier Safeguards application (EFS is in beta), lets an organization that already has Legacy ZDR use supported Covered Models, the models that require data retention, under it. To test it:

1. Choose a Legacy ZDR workspace in an organization set to internal use.
2. Send a request from that workspace to a supported Covered Model.

Success shows that the exemption is in place. Without the exemption, the request fails with a data retention error. The choice of model matters, since a model that the exemption doesn't support produces the same failure.